Self-hosting Claude Managed Agents, meaning both the service and the sandboxes, comes with ongoing duties. You run a server, its database, and the sandboxes where the agent's tools execute, and you secure all three. Each release is yours to install. There is also a feature gap, as certain features exist only on the hosted service, which is the service as Anthropic runs it. Check the list of differences from the hosted service before you commit.